**Off on a GitHub organization's row in Claude Code Review**

**Off** is the **Review runs** option that turns off Claude Code Review for a whole GitHub organization. An Owner or Claude Ship admin selects it after clicking **Edit** on the organization's row in **Organization settings > Claude Ship** on claude.ai. Its reach includes repositories in that GitHub organization that were added one at a time, which are turned off as well.